Suppose an interview participant asks for a feature, yet their workflow shows they never use anything similar. The gap reflects a general pattern: people's actions often differ from what they say they want. Claude is instructed to record that contradiction and to look for preferences revealed through actual behavior, treating behavior as stronger evidence than stated preference. The instruction comes from the synthesize-research skill in Anthropic's product-management plugin, published in anthropics/knowledge-work-plugins on GitHub.